An access token printed by `gcloud auth application-default print-access-token` can authenticate a request that reads a Claude telemetry destination, an organization's OTLP/HTTP endpoint for exported spans. Set `ANTHROPIC_GOOGLE_CLOUD_PROJECT` to the project and `DESTINATION_ID` to the `tdst_...` ID, then run:

```bash
curl https://claude.googleapis.com/v1/projects/$ANTHROPIC_GOOGLE_CLOUD_PROJECT/locations/global/claudeOrganization/invoke/v1/organizations/telemetry_destinations/$DESTINATION_ID \
    -H 'anthropic-version: 2026-10-21' \
    -H "Authorization: Bearer $(gcloud auth application-default print-access-token)"
```

That command is how Retrieve a Telemetry Destination is called on Google Cloud (Anthropic managed).